**I've built up a lot of Claude Code setup in my repo. If I write my own agent with the Claude Agent SDK, do I have to recreate all of it in code?**

No. The Claude Agent SDK shares its foundation with Claude Code, so an agent that you build with it can use the same features that live in files on disk. That includes project instructions (your `CLAUDE.md` files and rules), skills, hooks, and more. Which files get loaded depends on the setting sources option, called `setting_sources` in Python and `settingSources` in TypeScript. Leave that option out and the SDK's `query()` function reads the same filesystem settings that the Claude Code CLI reads, so your existing setup carries over.